To judge how large a client's alternative investments are, an advisor needs the rest of the household picture beside them. That picture consists of liquid or investable assets, cash on hand, household AUM (assets under management) and the percentage that the IPS (investment policy statement) or model targets for alternatives. In the Claude for Financial Advisors plugin from Anthropic, these come from Orion Connect, Addepar or Envestnet, and the step that collects them is Step 2 of the alts-brief skill, titled "Liquid Book & IPS Target".